Two config blocks sit side by side in a PHP onboarding service for a crossword and puzzle publisher's platform, one per client arrangement. The second has blank values, because the developer expects it to need its own beta name, attestation and status field.

It needs none of them. On Claude Platform, Enterprise Frontier Safeguards (EFS) and zero data retention (ZDR) share one mark on the customer's user profile. The `platform-efs-attestation-2026-11-05` beta and the `policy_attestations` field (`policyAttestations` in PHP and Java, `PolicyAttestations` in C# and Go) are the same for both, so one block of values serves either case.

Because the mark is shared, a ZDR customer's status is read from `programs.efs.status` (`Programs.Efs.Status` in C# and Go), despite the EFS name. ZDR does keep its own terms and its own workspace.